**The self-hosted Managed Agents server and telemetry storage**

The self-hosted Claude Managed Agents server keeps no log files, and it stores no traces or metrics. It writes its log to standard error and sends traces and metrics, once they are turned on, to the destinations you configure. How long any of that data lasts is therefore determined outside the server, by your log pipeline, your collector, and your tracing backend.